When an administrator needs to confirm that the organization's Remote Control setting arrived on a developer's machine, the answer is a line labeled `Organization policy`, which reports either the place Claude Code got the policy or the reason loading failed. During a session, `/status` displays it if the policy failed to load. To see it on that machine, run `claude doctor` there, using Claude Code v2.1.261 or later.